**Porting our Claude Tag cleanup tool from Python to Go and PHP. What's the field on the delete response that says which credential was removed?**

The response to deleting a Bundle credential holds the deleted credential's ID in `bundle_credential_id`. That's the name in the Python SDK. The spelling changes in these SDKs:

| SDK language | Field |
| --- | --- |
| Go | `BundleCredentialID` |
| C# | `BundleCredentialID` |
| PHP | `bundleCredentialID` |
| Java | `bundleCredentialId` |

PHP ends in an uppercase `ID`, while Java ends in `Id`. In Python, the field is read like this:

```python
import anthropic

client = anthropic.Anthropic()

deleted = client.beta.organization.claude_tag.bundles.credentials.delete(
    "apc_01SvpyRQK3nN6eH9uhRA7n1q",
    bundle_id="capp_011CZkZjLP1cWxj5EtMmdgbq",
)

print(deleted.bundle_credential_id)
```

The Claude Tag API is a beta for Claude Enterprise organizations only.